**Q: Our legal team works in Google Workspace rather than Microsoft Office. Can the tabular review in Anthropic's corporate-legal plugin give us a Google Sheet, or is it Excel only?**

It can produce a Google Sheet. The tabular-review skill, part of the corporate-legal plugin in Anthropic's claude-for-legal GitHub repository, includes a Google Sheets output spec written for teams on Google Workspace. The Sheets workbook mirrors the Excel output exactly, with the same sheets and the same semantics, but it uses Sheets-native mechanics to build them. When both the Excel path and the Sheets path are available, the spec tells Claude to ask you which format you prefer. Claude is not supposed to guess the format from its environment.